Claude has just asked Fatima's Python inventory assistant to run a stock lookup, giving a name and some input values. The lookup lives on a separate server, and Fatima is about to write her own messaging code to forward the request there.

Since that program is an MCP server, she can skip this work. An MCP client, the component that connects an application to the server, executes the tool through the client session of the MCP Python SDK. The Claude Academy course "Claude with Amazon Bedrock" puts this method in a wrapper class around the session:

```python
async def call_tool(
    self, tool_name: str, tool_input: dict
) -> types.CallToolResult | None:
    return await self.session().call_tool(tool_name, tool_input)
```

Fatima passes the tool's name as a string and its input parameters as a dictionary. The session handles the communication details. The declared return type is `types.CallToolResult | None`.